# Where extended thinking runs on the Claude API

Extended thinking is a legacy way of getting Claude to reason before it answers. The developer sets `thinking.type` to `"enabled"` and supplies `budget_tokens`, a token target for the reasoning. Only select Claude models support it, always through the Messages API, and each supported model carries one of two statuses: available or deprecated. The list of models also changes from one platform to another, so a statement about support needs both a model and a platform.

On the Claude API, five models are covered. Claude Mythos Preview, Claude Opus 4.5 and Claude Haiku 4.5 have the status available. Claude Opus 4.6 and Claude Sonnet 4.6 have the status deprecated. Claude 4.7 and later models do not support the setting and return a 400 error for requests that include it.

| Model | Status on the Claude API's Messages API |
| --- | --- |
| Claude Mythos Preview | Available |
| Claude Opus 4.5 | Available |
| Claude Haiku 4.5 | Available |
| Claude Opus 4.6 | Deprecated |
| Claude Sonnet 4.6 | Deprecated |

Claude Mythos Preview is the model with the narrowest reach. Its extended thinking support is listed for the Claude API alone and does not appear for Amazon Bedrock, Claude Platform on AWS, Google Cloud or Microsoft Foundry.

The per-model status sits inside a wider picture: the feature as a whole is deprecated, and adaptive thinking (`thinking` type `"adaptive"`) is the recommended alternative. A fixed budget is meant for models that reject adaptive thinking and for existing code that has not yet been migrated.